Self-hosted environments for Claude Code are a way for an organization to run Claude Code sessions on its own infrastructure instead of on Anthropic-hosted infrastructure. Anthropic announced them on August 6, 2026, in an article titled "Run Claude Code sessions on your own compute," which said the feature was in public beta at that date.